A verify query in `/math-proof:siege`, a skill of Anthropic's math-proof plugin, asks a worker to check a written proof chain. It carries the complete argument verbatim, assembled from the answer file with the shell (`cat`, `sed`) rather than retyped or paraphrased. It asks for a step-by-step check of every inference, ending in an explicit verdict on whether the chain proves the claim exactly as stated. Verify queries count as attempt queries, with the first line `kind: attempt`. A positive certification is recorded in the ledger as a PROVED [AUDIT] line that names the query's locator and cites by number the [GOAL] entry it certifies.